**Which Python message code survives the upgrade to `anthropic` 2.0.0**

Plain dicts like `{"role": "user", "content": "Hello"}` keep working with the Claude API in Python SDK v2, as do type annotations. Two patterns fail at runtime with a `TypeError`: constructing a message by calling the type name, which type checkers also flag, and defining a subclass of it. The names involved are `MessageParam` and `BetaMessageParam`, now unions. Build the message as a dict, and base any subclass on a per-role type such as `UserMessageParam`.

```python
message: MessageParam = {"role": "user", "content": "Hello"}
```